**Q: Users can paste anything into our app, and some paste enormous documents that go straight to the Claude API. How do we keep that from blowing up spend?**

Put an ingestion gate in front of the model call, built on the token-counting endpoint. Count the tokens in the user's input first, and decide what to do before the payload reaches the model. For oversize input you have three options: truncate it, summarize it, or route it to the Files API instead of inlining it in the prompt. Which one fits depends on the task. One limit affects the design: the token-counting endpoint rejects server tools, so a counting request that includes them will fail.